No status event follows `workflow_run.status_ended` for the same run. In Claude Managed Agents (beta), this event closes the status sequence of a dynamic workflow run, whatever the outcome was. Its payload has `workflow_run_id`, which identifies the run, and `result`, which states how the run ended. The event has no top-level `error` field; when the run failed, the details sit in `result.error`.